No traffic has touched the key in a year, yet the developer of a board-game rules explainer can't remove its entry from the Claude Console. Every active workspace checks out as unrelated. The workspace for last year's beta, now archived, wasn't on the list that was checked.

That entry is the record Claude keeps under customer-managed encryption keys (CMEK), pointing to a key in the company's key management service (KMS). **Delete encryption key** removes the record, and it is possible only while no workspace uses the key. Archived workspaces count, so the archived beta workspace is what blocks the deletion. An attached key also can't be removed from its workspace or replaced.

For a record that no workspace uses, active or archived, deletion is allowed, and it can't be undone. Deleting the key itself in the KMS is a different action.